**Switching a resumable request from non-streaming to streaming**

An application that begins to stream its requests has to look in a different place for an unfinished block. In the Resumable Messages beta on the Claude API, a response lists such a block from its start in a dedicated field, but a stream never fills that field. Hand-written stream code watches `content_block_stop` for `"incomplete": true` and keeps the flagged block out of `content`. With the SDK's streaming helpers, that step is handled: they relocate the block from `content` to the dedicated field, `incomplete_content`.